# How to ask a follow-up question after a web search (Claude Messages API, Python)

A follow-up request has to carry the earlier search results back to Claude. Those results travel in the `encrypted_content` field of each `web_search_result`, and the API decrypts that field on later requests to put the results back in Claude's context.

**1. Replay the assistant's content blocks untouched.**

```python
import anthropic

client = anthropic.Anthropic()
tools = [{"type": "web_search_20250305", "name": "web_search", "max_uses": 5}]
messages = [{"role": "user", "content": "When was Claude Shannon born?"}]

first = client.messages.create(
    model="claude-opus-5-6", max_tokens=4096, messages=messages, tools=tools
)

messages.append({"role": "assistant", "content": first.content})
messages.append({"role": "user", "content": "And when did he die?"})

second = client.messages.create(
    model="claude-opus-5-6", max_tokens=4096, messages=messages, tools=tools
)
```

**2. Leave the encrypted fields in stored history.** A request whose `encrypted_content` has been altered or removed is rejected with a 400 validation error. Citations hold a second value to preserve: each `web_search_result_location` has an `encrypted_index`, a reference that multi-turn conversations must also send back.

**3. Look at `stop_reason` before adding the next question.** The code above assumes that the first turn finished. A long-running search turn can come back with `stop_reason: "pause_turn"`, which means that the API paused it. Resume by sending the paused assistant message, unchanged, in a new request.

**4. Use the token if Resumable Messages is on.** Resumable Messages is a beta feature with its own way to continue. When the request enables it, continue a `pause_turn` response with the resumption token for that response. Sending a continuation that enables Resumable Messages but omits the token can produce a 400 error.